**We prototyped a Claude classifier in Jupyter and the scores look good. What does evaluation need to look like for production?**

Notebooks are excellent for rapid iteration and exploration, but the Claude Cookbook guide "Classification with Claude" says production classification systems call for more robust evaluation infrastructure. It names five needs:

- **Larger test sets:** hundreds or thousands of examples, not just the 68 the guide uses.
- **Multiple prompt variants:** A/B tests of different phrasings, structures and approaches.
- **Model comparisons:** runs across Claude models, such as Haiku versus Sonnet.
- **Regression detection:** checks that a prompt change has not accidentally lowered accuracy.
- **Version control:** a record of prompt performance over time as the system evolves.

For this work the guide turns to a dedicated tool, the open-source evaluation toolkit Promptfoo.